**Our shell scripts call the Claude API with `curl`, parse with `jq`, and loop over pages of list results. I assume we keep the parsing and looping if we move to `ant`?**

You can drop both. The `ant` CLI, Anthropic's terminal tool for the Claude API, has a built-in `--transform` query that extracts fields from a response, which makes a separate tool such as `jq` unnecessary for that job.

Paging is covered as well. When you call a list endpoint through `ant`, the CLI paginates automatically, so the script doesn't need its own loop to fetch further pages. These are two of the practical differences between `ant` and raw `curl` requests.